**From returned bid to buyer's decision: steps 11 to 13 in order**

The file `bid-comparison.md`, part of the supplier-quote-request skill in the Claude for Manufacturing plugin, sets out the sequence that follows the arrival of supplier bids. Each figure stays traceable along the way.

**Step 11, "Ingest each bid".** Whatever form a bid takes (PDF, email, spreadsheet or pasted text), Claude reads it into the record shape defined in `shared/contracts/supplier-bid.md`. There is one record per response, and each value has a `source_ref`. Under the rule "Map, never normalise", the record contains what the supplier stated.

**Step 12, "Compare, in code".** The comparison is built from those records. Code computes every figure, the figures are printed from the result, and a figures block follows `shared/computed-figures.md`. Retyping a price from a PDF into the table is ruled out. Each quantity break gets its own table with this header:

```
| Supplier | Approval | Unit price | Extended (unit × qty) | Tooling | MOQ | Lead time FA / production | Clauses | Exceptions | Validity | Readiness | Source |
```

The last column is mandatory on every table. It identifies the particular file and page, sheet or email behind each bid, never just "the bid files", on the grounds that an untraceable figure is one the buyer will re-key. The finished comparison is internal and stays out of every SENDABLE block, the marked drafts meant for suppliers.

**Step 13, "Recommend, then record the buyer's decision".** This step derives each bid's status, either *ready for buyer review* or *provisional* with the open items named. That status fills the Readiness column of the same table, and there is no second full table. The evidence for each prerequisite sits below in collapsible detail that is never removed. The decision itself belongs to the buyer.